Every time the museum hires a new exhibit writer, the senior editor spends a week repeating the same advice about label length, tone and the order of drafting steps. None of it is written down, and he now finds himself giving Claude the same talk.

A skill is meant for this kind of material. Skills are reusable instructions that teach Claude how to do something, and they can also hold scripts, templates and assets. In its December 19, 2025 article "Extending Claude's capabilities with skills and MCP servers," Anthropic says skills capture "the knowledge that would otherwise live in your head, or that gets re-explained every time someone new joins the team."

The editor can write his usual advice into a skill's instructions and add a label template. According to Anthropic, Claude has to guess at what you want without such context, and can follow your playbook with it.